**Q: How do I get a PDF onto Anthropic's servers through the Claude API? Do I just POST JSON with the contents in it?**

Not JSON. The Claude API's Upload File method, listed among the beta Files methods in the API reference, takes a `POST` to `/v1/files` with a form-data body. Set the header `Content-Type: multipart/form-data` and put your PDF in a form part called `file`:

```bash
curl https://api.anthropic.com/v1/files \
    -H 'Content-Type: multipart/form-data' \
    -H 'anthropic-version: 2026-10-21' \
    -H "Authorization: Bearer $ANTHROPIC_API_KEY" \
    -F 'file=@/path/to/file'
```

The `-F` option attaches the file as binary form content. A successful call comes back as a `BetaFileMetadata` object describing what you uploaded.